# Worked example: a non-host bot uses Raw Streaming in a Zoom meeting

A developer builds a Windows bot with the Zoom Meeting SDK. The bot joins meetings as a non-host and captures raw data through Raw Streaming, the method that relies on live streaming permission. The steps come from the Zoom plugin's Windows raw video capture guide in Anthropic's knowledge-work-plugins repository.

**Version check.** Raw streaming by a non-host needs SDK 5.12.8 or later, whereas a host can stream from 5.11.0. The recording thresholds are separate: 5.9.0+ for raw recording and 5.13.5+ for requesting local recording permission.

**Conditions.** Raw Streaming requires three things at once. The host's account must be Pro, Business, Education or Enterprise, the host must be licensed for live streaming, and the current user, here the bot, must hold raw live streaming permission.

**Getting permission, option A.** The bot asks at runtime, passing its name and a description URL as wide strings, and listens for the `onRawLiveStreamPrivilegeChanged` callback to learn when the request is granted.

```cpp
IMeetingLiveStreamController* streamCtrl = meetingService->GetMeetingLiveStreamController();
streamCtrl->RequestRawLiveStream(L"My AI Bot", L"https://example.com/description");
```

**Getting permission, option B.** An OAuth app privilege token skips the request to the host. The OAuth app asks for `Meeting_token:read:admin:live_streaming` (admin) or `Meeting_token:read:live_streaming` (user), calls `GET /meetings/{meetingId}/jointoken/live_streaming`, and passes the token in the `app_privilege_token` join parameter.

**Starting the stream.** With streaming permission in hand, the bot calls `StartRawLiveStream()` on the live stream controller.

```cpp
SDKError err = streamCtrl->StartRawLiveStream();
if (err != SDKERR_SUCCESS) {
    std::cerr << "[VIDEO] StartRawLiveStream failed: " << err << std::endl;
    return;
}
```

From here the bot follows the same subscription process that raw recording uses.